The Microsoft 365 connector in Claude Desktop (Claude for Government) uses a sign-in host and a Microsoft Graph host that vary with the tenant's Azure cloud, and member devices need outbound HTTPS access to both:

| Azure cloud | Sign-in host | Microsoft Graph host |
| - | - | - |
| Commercial and GCC | `login.microsoftonline.com` | `graph.microsoft.com` |
| US Government GCC-High | `login.microsoftonline.us` | `graph.microsoft.us` |
| US Government DoD | `login.microsoftonline.us` | `dod-graph.microsoft.us` |

GCC, Microsoft's standard Government Community Cloud, shares the commercial hosts.